**Sector KPIs, with ROE and ROIC as the fallback**

Two or three indicators suited to a company's sector, for example same-store sales, subscriber count or net interest margin (NIM), can appear on an equity research tear sheet if the data contains them. Lacking any sector-specific figure, return on equity (ROE) and return on invested capital (ROIC) are calculated from financials that were pulled earlier. When room on the page runs short, the block is left out. The S&P Global tear-sheet skill titles this optional block Key Operating Metrics.